`--setting-sources` lets you exclude a settings source in Claude Code, and doing so stops some or all of that source's `sandbox.credentials` entries, which protect files and variables from sandboxed commands. Exclude project or local settings, and none of their entries apply. Exclude user settings, and the result is partial: `deny` entries still apply and file masks become read blocks, but variable masks are dropped, so commands see the real value instead of a placeholder.